The address `mcp.relayorb.com` is the endpoint reached by the Relayorb connector. That connector is one of two parts bundled in the RelayOrb plugin on the Claude marketplace. Its companion is a separate component with the lowercase name `relayorb`, so installing the plugin brings both the connection to that host and the `relayorb` component.